Lumin, the Claude marketplace plugin for contracts, templates, e-signatures and PDFs, lists two agreement tools among its 16 tools:

- `lumin_post_agreement`
- `lumin_get_agreement_file`

Agreements are central to how the plugin is described in its listing: connecting Lumin to Claude lets a user create agreements, send them for signature and track them through to completion.